When the same deliverable comes due repeatedly, a Claude Cowork user can place it on a cadence, and the way to do that is to schedule a task. This differs from running Cowork in the cloud, which is in beta on eligible plans and suits handing off something from a phone when it comes to mind off-hours. Scheduling is the option meant for work that recurs.